Tidying up before an office move, the developer of an aquarium's exhibit-care assistant drafts a chore list: rerun initialization "just in case" and remove a certificate authority (CA) entry that looks old. No error or instruction prompted either item.

Both should come off the list. On a Claude Enterprise MCP tunnel, run setup or revoke a CA only when a step or fix sends you to do so. An unprompted run carries risk: on Docker Compose, for instance, setup on an added host can add a second CA to the tunnel and replace that host's certificate.

When a fix does call for work on the tunnel's page, the person who opens it is an Owner, meaning someone with the Owner or Primary Owner role. That person goes to **Organization settings > Tunnels** in claude.ai, at https://claude.ai/admin-settings/tunnels, and opens the tunnel's page from there.